**Q: Claude Enterprise plugin components: hook vs MCP server vs CLI?**

All three are component types that a plugin can contain. A plugin is a package that extends Claude for the members of a Claude Enterprise organization.

A hook is an action that runs automatically when an event occurs in a session, for example before Claude uses a tool. An MCP server is a Model Context Protocol connection from Claude to the tools and data of another system. A CLI is a command-line program that the plugin allows Claude to run.

Choose a hook when something should fire on a session event, an MCP server when Claude needs to reach another system, and a CLI when Claude should be able to run a program.